No separate installer is needed to get Cowork onto a Mac. An administrator wondering what extra package to add to a deployment for it can leave that step out, because the installation happens automatically alongside the main app. The thing to download and install is Claude Desktop for macOS, and Cowork arrives as a result of that install.